**Our team works mostly in SQL and Python. Can we reach Claude in Snowflake with those, or do we need to learn something new?**

Those two are both supported. Anthropic's Snowflake case study says the integration lets Snowflake customers access Claude through familiar SQL, Python and REST API interfaces, and it notes that this helps with easy adoption. A team that already writes SQL or Python can therefore keep using those languages, and the REST API is a third route. Claude runs inside Snowflake's security perimeter, so customers can build and deploy AI applications while their data stays governed.